**Which version pin applies to your MCP server build?**

The `build-mcp-server` skill is the entry point of Anthropic's mcp-server-dev plugin in the claude-plugins-official repository. It asks about the use case and then recommends a build path. Parts of the plugin's guidance depend on specific versions, and the dependency differs with what is being built. Every pin below was last verified in 2026-03.

**If the server needs interactive widgets in chat,** the work passes to `build-mcp-app`. That skill refers to the `@modelcontextprotocol/ext-apps` package through a CDN pin, fixed at 1.2.2. The version is written in two files, the skill's `SKILL.md` and its `widget-templates.md` reference.

**If the server must touch the local machine,** the path is `build-mcpb`, which packages a local stdio server with its runtime as an MCPB bundle. Its reference `build-mcpb/references/manifest-schema.md` describes manifest schema v0.4. The matching schema file lives in the `anthropics/mcpb` GitHub repository, on the main branch, at `schemas/mcpb-manifest-v0.4.schema.json`. The plugin's `versions.md` checks it by fetching the file's headers and printing the first line:

```bash
curl -sI https://raw.githubusercontent.com/anthropics/mcpb/main/schemas/mcpb-manifest-v0.4.schema.json | head -1
```

**If the server follows the Cloudflare Workers deployment reference,** the relevant file is `deploy-cloudflare-workers.md`, under `build-mcp-server`. Two things in it are version-sensitive. The first is Cloudflare's `agents` SDK together with its `McpAgent` API. The second is the location of the template, `cloudflare/ai/demos/remote-mcp-authless`.